# Code review: creating a user profile on Claude Platform on AWS

A pull request ports a customer-registration script to Claude Platform on AWS. The script calls Create User Profile, the Claude API beta endpoint that registers an end customer. The submitted version:

```bash
curl https://api.anthropic.com/v1/user_profiles \
    -H 'Content-Type: application/json' \
    -H "Authorization: Bearer $ANTHROPIC_API_KEY" \
    -d '{"name": "Example User", "country": "US", "reference_id": "user_12345"}'
```

**Comment 1, host.** This is still the direct Claude API. On Claude Platform on AWS the URL is regional: `https://aws-external-anthropic.$AWS_REGION.api.aws/v1/user_profiles`.

**Comment 2, authentication.** Drop the bearer API key. The AWS call is signed with SigV4, AWS's request-signing scheme, using `--aws-sigv4`, `--user` for the access key pair and the `x-amz-security-token` header for the session token. The documented AWS example also passes `anthropic-workspace-id`.

**Comment 3, body shape.** `country` and `reference_id` are not top-level fields. They belong in `external_user_details` with `account_status`, `entity_type` and `onboarded_at`, while `name` and `metadata` sit at the top. The body is the same one used on the direct API.

**Comment 4, headers.** Add `anthropic-version: 2026-10-21` to match the documented examples, which send it on the direct API, AWS and Google Cloud (Anthropic managed) alike and send no `anthropic-beta` header.

The revised call:

```bash
curl https://aws-external-anthropic.$AWS_REGION.api.aws/v1/user_profiles \
    -H 'Content-Type: application/json' \
    -H 'anthropic-version: 2026-10-21' \
    --aws-sigv4 "aws:amz:$AWS_REGION:aws-external-anthropic" \
    --user "$AWS_ACCESS_KEY_ID:$AWS_SECRET_ACCESS_KEY" \
    -H "x-amz-security-token: $AWS_SESSION_TOKEN" \
    -H "anthropic-workspace-id: $ANTHROPIC_AWS_WORKSPACE_ID" \
    -d '{
          "external_user_details": {
            "account_status": "active",
            "country": "US",
            "entity_type": "business",
            "onboarded_at": "2024-11-02T08:15:00Z",
            "reference_id": "user_12345"
          },
          "metadata": {},
          "name": "Example User"
        }'
```